`always_allow` and `auto` are both the wrong permission policy for a Claude Managed Agents (beta) tool that can move money. Payments, withdrawals, transfers and payouts are examples. Such a tool needs `always_ask`, with a person approving every single call. When the tool is a custom tool, which your application runs, the application should not execute a call until a person has approved it.

```python
"permission_policy": {"type": "always_ask"}
```